New tasks and chats can go missing from Claude Code metrics in Claude Console when an organization on the Claude API sets `DISABLE_TELEMETRY` to `1` in the Enterprise Admin Console's Claude Code JSON. From Claude Desktop 20.24353.0 on, the Claude tab follows some `env` variables there that cut telemetry to Anthropic; otherwise it follows just the **Desktop 3P** fields. Product analytics have their own control, the **Block nonessential telemetry** switch on the **Telemetry & updates** page.

```json
"env": {"DISABLE_TELEMETRY": "1"}
```